# Troubleshooting: a tool computed a number or an object, and the tool runner needs text

**Applies to:** the beta tool runner in the Java, PHP and Ruby SDKs for the Claude API. The tool runner is an SDK helper that executes your tools when Claude calls them and sends the results back.

**Situation.** Your tool function holds a sum, a hash or an array, and you are unsure what to return.

**Rule.** Structured data, such as a JSON object or a number, must be encoded as a string before it is returned. A returned string becomes a single text content block. Each language does the encoding differently.

**Java.** The lambda given to `BetaRunnableTool.of` gets Claude's arguments already parsed into an instance of the input class, here a `CalculateSum` class with public fields `double a` and `double b`. Its return type is `BetaToolResultBlockParam.Content`, so there are two steps: turn the number into a `String`, then wrap that text with `ofString`.

```java
BetaRunnableTool calculateSum = BetaRunnableTool.of(
    CalculateSum.class,
    input -> BetaToolResultBlockParam.Content.ofString(
        String.valueOf(input.a + input.b)));
```

**PHP.** The `run` closure takes the arguments as an array and declares a `string` return type. Cast numbers, and pass arrays through `json_encode`.

```php
run: fn (array $input): string => (string) ($input['a'] + $input['b']),
```

```php
run: fn (array $input): string => json_encode([
    'temperature' => '20°C',
    'condition' => 'Sunny',
]),
```

**Ruby.** Inside the `call(input)` method of an `Anthropic::BaseTool` subclass, each field is read like a method. Finish with `.to_s` for a number or `JSON.generate` for a hash.

```ruby
def call(input)
  (input.a + input.b).to_s
end
```

```ruby
def call(input)
  JSON.generate({temperature: "20°C", condition: "Sunny"})
end
```

**Check.** Look at the last expression of the tool function. In Java it should be a `BetaToolResultBlockParam.Content`, and in the PHP and Ruby forms shown here it should be a string.